**Worked Example: One Failing Test and Four Skills of the Cypress Plugin for Claude**

Suppose a developer has added the Cypress plugin from the Claude marketplace and has an end-to-end (E2E) test that failed in a Cypress Cloud run. The four requests below each match the description of a different skill in the plugin.

**Request 1: "Show me the failure screenshots for that run in Cypress Cloud."** A mention of Cypress Cloud or cy-cloud is what cypress-cloud-cli is meant for. That skill runs the cy-cloud CLI, a command-line tool, and can inspect failure screenshots and Test Replay data along with organizations, projects, runs, specs and tests.

**Request 2: "Explain how this test works."** Here the fit is cypress-explain, which explains both E2E and component tests. Had the developer asked how Cypress itself works, the same skill would apply, since it answers questions about Cypress use and behavior.

**Request 3: "Fix the test."** Changes to tests belong to cypress-author. It creates, updates and fixes Cypress tests of both kinds, E2E and component. Requests to add tests, write tests, test a file or component, or produce a new spec also fall under it.

**Request 4: "Rerun the spec and check the result."** This job matches cypress-tap, which drives a Cypress open-mode session through this command:

```
cypress tap
```

With it the skill runs and reruns specs, waits for fresh results, and inspects reporter and command logs. If the test still fails, cypress-tap can also query or rewind the app under test, for example through the DOM.